**Q: I followed the Kotlin version of the MCP "Build an MCP server" weather tutorial. I assumed it spoke the 2026-07-28 protocol, so any client should connect, right?**

Not any client. The Kotlin weather server uses Model Context Protocol (MCP) version 2025-11-25, which is the version supported by the latest stable release of the MCP Kotlin SDK. Whether a client can connect depends on the protocol versions it supports:

- A client that also supports 2025-11-25 can connect to the Kotlin server.
- A client that supports only 2026-07-28 cannot connect to it.

Before pairing a client with this Kotlin server, check that 2025-11-25 is among the protocol versions the client supports.